**Decision Guide: Does the Dealpuffin Plugin Fit a SaaS Founder's Needs?**

A founder selling software as a service (SaaS) can check the Dealpuffin plugin for Claude against three questions. The answers below come from the plugin's listing in the Claude marketplace.

**Which billing provider holds the coupons?**
Dealpuffin's listing names three billing providers whose coupons a founder can sync: Stripe, Paddle and Polar. A founder who bills through one of them is covered by that claim. No other provider is named.

**Is the job one that the plugin claims to help with?**
By the listing's account, founders get help with putting products on the marketplace, syncing billing coupons, publishing deals, managing reviews and attaching verified proof points. Its examples of proof points are MRR (monthly recurring revenue) and uptime (how consistently a service stays available). Each of these jobs is done through the Dealpuffin skill and a remote MCP (Model Context Protocol) server, which supplies tools that Claude can call.

**What tools does the plugin list?**
Dealpuffin lists 14 tools. Sorted by the noun in each name, they are:

| Noun in the name | Tools |
|---|---|
| Product | `get_product`, `submit_product`, `update_product` |
| Coupon | `connect_coupon_provider`, `list_my_coupons`, `publish_coupon` |
| Proof | `connect_proof_point`, `update_proof_config` |
| Offer | `search_offers`, `reveal_offer` |
| Review | `create_review` |
| Other | `list_categories`, `list_wishes`, `submit_feedback` |

The grouping follows the wording of the names only, since the listing presents the tools as one alphabetical list.

As an example, a founder who bills through Paddle and wants to publish a deal with an uptime figure attached matches the listing on the provider, on the publishing job and on the type of proof point.